# Rollout checklist: Locked down profile for Claude Desktop on 3P

Use this checklist to verify a Claude Desktop on third-party (3P) configuration against the Locked down security profile, the example set of keys for air-gapped or maximally restricted environments.

**Mode**
- [ ] `deploymentMode` is `3p`.

**Five keys are `true`**
- [ ] `disableDeploymentModeChooser`
- [ ] `disableEssentialTelemetry`
- [ ] `disableNonessentialTelemetry`
- [ ] `disableNonessentialServices`
- [ ] `disableAutoUpdates`

**Seven keys are `false`**
- [ ] `modelCatalogEnabled`
- [ ] `isLocalDevMcpEnabled`
- [ ] `isDesktopExtensionEnabled`
- [ ] `skillCreationEnabled`
- [ ] `userPluginMarketplacesEnabled`
- [ ] `userPluginUploadsEnabled`
- [ ] `scheduledTasksEnabled`

**Lists and endpoints**
- [ ] `disabledBuiltinTools` is `["WebSearch","WebFetch"]`.
- [ ] `allowedEgressHosts` is the empty list `[]`. The key is named `coworkEgressAllowedHosts` on a Claude apps gateway and before Claude Desktop 19.28495.0.
- [ ] `allowedWorkspaceFolders` is `[{"path":"~/Documents/Claude"},{"path":"~/Claude/Projects"}]`.
- [ ] `otlpEndpoint` points at your collector.
- [ ] The inference-provider keys for your cloud have been added.

**Ownership**
- [ ] Someone on your team owns log collection, because the app sends Anthropic no telemetry or logs under this profile.
- [ ] Someone on your team owns update distribution, because Anthropic does not deliver updates under this profile.

**Provider check**
- [ ] You know whether your provider is Microsoft Foundry, the Claude API, Claude Platform on AWS, or Claude Models on Google Cloud (Anthropic managed). On all four, conversation content reaches Anthropic-operated infrastructure even with every key above in place. On Microsoft Foundry, this happens because the Claude models behind the inference endpoint run in a service that Anthropic operates.